`/privacy-legal:matter-workspace list` is a subcommand of the matter-workspace skill in the privacy-legal plugin, part of Anthropic's claude-for-legal GitHub repository. A matter is one client or engagement kept in its own folder. The subcommand enumerates `matters/*/matter.md`, reads each file's front-matter or first few lines to extract the status, and prints a table with these columns:

| Slug | Client | Matter type | Status | Opened | Active |
|---|---|---|---|---|---|

The currently active matter is marked with `*`. If any matters exist in `_archived/*`, they appear under a separate "Archived" heading.